Shipping apps, databases and agents to production in minutes is the claim made by one of the agents-and-products entries in the Claude Marketplace on claude.com. The entry is aimed at developers and appears under the heading "Agentic Cloud Infrastructure | Powered by Claude". The company behind that entry, and the source of the "in minutes" claim, is Railway.